**How the MCP tunnel proxy turns a hostname into a route key**

A request for `echo.abcd1234.tunnel.anthropic.com` has to be reduced to `echo` before the MCP tunnel proxy can find its upstream, because the `routes` map is keyed by subdomain alone. To do that, the proxy needs to know which suffix to remove. In the Docker Compose deployment of Claude Platform's MCP tunnels, currently in research preview, that suffix comes from a mandatory setting in `config/mcp-proxy.yaml` named `tunnel_domain`:

```yaml
tunnel_domain: abcd1234.tunnel.anthropic.com
routes:
  echo: http://hello-mcp:9000
```